**Q: My Vercel logs for the claude-quickstarts self-hosted sandbox demo say `REFUSED`. What happened, and can I override it?**

The work item arrived with no per-session secret. The demo's Vercel Function normally gives the Sandbox only that secret, so the environment key never reaches the agent. Some environments do not issue per-session secrets, though, and for such an item the function refuses it, force-stops it and logs `REFUSED`.

An override exists. Set `ALLOW_ENVIRONMENT_KEY_IN_SANDBOX=true` using `vercel env add`, and the item runs anyway with the environment key inside the Sandbox. The agent there runs arbitrary bash and can read whatever the Sandbox holds, so enable this only when every session in the environment trusts every other session.